Ultrareview, the research preview cloud code review that Claude Code runs with `/code-review ultra`, delivers its results as a notification in your session once the review finishes. The notification contains the verified findings. Every finding gives the file location along with an explanation of the issue, which is enough for you to ask Claude to fix the problem directly.